At a university lab, Dr. Okafor's students run Claude Code in the Desktop app against remote compute machines. Some machines have fixed names, while for others the students run a script to find out which host to use. The lab's sysadmin also wants sessions kept to the lab's own machines.

Three Claude Code settings cover Desktop SSH sessions. `sshConfigs` adds SSH connections to the Desktop environment selector, which suits the machines with fixed names. `sshHostCommands` adds connections to the same selector whose host comes from a command, which fits the script-based lookup. Both go in user settings (`~/.claude/settings.json`) or managed settings, not in project or local files.

The limit comes from `sshHostAllowlist`, which restricts the hosts that Desktop SSH sessions can reach. It is managed-only, so the sysadmin must deploy it through the organization's managed settings.